**Checking MCP server load results in continuous integration**

A team that wants load tests of its Model Context Protocol (MCP) server to be part of continuous integration (CI) can work with thresholds and baselines. Support for both is included in the load testing of the MCP Inspector (`@modelcontextprotocol/inspector`). That load testing covers concurrent as well as sustained load, and it can be driven from the web client, from the CLI client, or from the experimental `mcpdo` connection client.